`GET /v1/compliance/activities` accepts a time window through `created_at.gte` and `created_at.lt`, which is how window polling of Anthropic's Compliance API Activity Feed is done. This cURL request authenticates with a Compliance Access Key in the `x-api-key` header, sends `anthropic-version: 2026-10-21`, and asks for a one-hour window at the maximum page size of 5,000.

```bash
curl --fail-with-body -sS -G \
  "https://api.anthropic.com/v1/compliance/activities" \
  -H "x-api-key: $ANTHROPIC_COMPLIANCE_ACCESS_KEY" \
  -H "anthropic-version: 2026-10-21" \
  --data-urlencode "created_at.gte=2026-04-20T07:00:00Z" \
  --data-urlencode "created_at.lt=2026-04-20T08:00:00Z" \
  --data-urlencode "limit=5000"
```